**Q: I have our group's UUID but no `rbac_group_...` id. Must I convert it before filtering skill usage? And I assume the filter uses whoever is in the group right now?**

No conversion is needed. On `GET /v1/organizations/analytics/skills`, the Claude API's beta Get Skill Usage endpoint (Claude Enterprise plan, `read:analytics` scope), an `rbac_group_id` filter accepts a bare group UUID or the tagged id. The tagged form, `rbac_group_...`, is emitted in responses and by the spend-limits API.

Current membership is not what gets matched. The filter uses time-of-usage attribution: it matches users who held the RBAC group at any point during each covered UTC day.

```
GET /v1/organizations/analytics/skills?date=2026-03-02&filter[]=rbac_group_id:{id}
```